**From Screening to Follow-Up: Section 8.2 Arranged Along a Participant's Path**

The FDA clinical protocol template in the clinical-trial-protocol skill of Anthropic's anthropics/healthcare repository is a format for Phase 2 and 3 trials under an Investigational New Drug (IND) or Investigational Device Exemption (IDE) application. Its Section 8.2, "Safety and Other Assessments," covers all procedures and evaluations that monitor safety and support understanding of the intervention's safety, plus those done for other purposes such as screening, eligibility and enrollment. Its requests can be laid out in the order a participant meets them.

1. **Before enrollment.** The protocol describes the sequence of screening events and the decision points on eligibility. It sets the time frame for screening procedures, for example within 28 days prior to enrollment. If a separate screening protocol exists, its role in identifying participants is described.

2. **When existing records are drawn on.** A medical chart or diagnostic results from regular medical care may be used for screening or trial data collection. In that case, Health Insurance Portability and Accountability Act (HIPAA) rules, other relevant federal or state laws, and local institutional requirements should be followed as applicable, and the protocol identifies the information obtained by reviewing existing data.

3. **At enrollment and first administration.** Any special conditions that must be achieved during enrollment and/or initial administration of the study intervention are discussed.

4. **During the study.** Adherence to the study intervention is assessed, or the writer points to Section 6.4, Study Intervention Compliance. The protocol also discusses which results of study-specific procedures, such as imaging or laboratory evaluations, will be provided to the participant.

5. **While an event is unresolved.** The entry on assessing adverse events describes provisions for follow-up of ongoing adverse events and serious adverse events (AEs/SAEs).